**Q: I've got a backend written in plain JavaScript and I'd like it to talk to Claude. Does Anthropic have an official library for that, or is it only for TypeScript people?**

Use the Anthropic SDK for TypeScript. Despite the name, it serves both languages: it provides access to the Claude API from server-side TypeScript or JavaScript applications, so a plain JavaScript backend qualifies. You get it from npm under the name `@anthropic-ai/sdk`.

The word "server-side" matters. The SDK's supported runtimes include Node.js 20 LTS or later (non-EOL versions), Deno v1.28.0 or higher and Bun 1.0 or later. Running it in a web browser is disabled by default so that your secret API credentials aren't exposed, and React Native is not supported at this time.